**A gcloud access token for archiving an agent**

The command `gcloud auth application-default print-access-token` supplies the credential in the documented request that archives a Managed Agents agent through `claude.googleapis.com`. Its output is placed after `Bearer` in the `Authorization` header, and three more headers go with it:

```bash
-H "Authorization: Bearer $(gcloud auth application-default print-access-token)" \
-H 'anthropic-beta: managed-agents-2026-04-01' \
-H 'anthropic-version: 2026-10-21' \
-H 'Content-Length: 0'
```

These four headers make up the header set of the beta Archive Agent example for Google Cloud (Anthropic managed).